**If a plugin gets a bad security scan result and one of our admins waves it through anyway, is that logged anywhere?**

It is logged in the Claude Compliance API activity feed, `GET /v1/compliance/activities`, under the type `claude_plugin_security_scan_override_updated`. The activity records that an administrator allowed a plugin version despite its security scan's verdict, or that such an allowance was revoked.

One activity type covers both directions, so check the `action` field, which says whether the allowance was recorded or revoked. Its values are `allowed`, `revoked` and `unspecified`. An admin approving the version shows up as `allowed`.

```
GET /v1/compliance/activities?activity_types[]=claude_plugin_security_scan_override_updated
```